Explicit tool-use instructions in the prompt are one way to get more tool calls from Claude Opus 4.8, a model that tends to prefer reasoning over tools. The instructions should say when the model ought to use its tools and how to use them properly. For instance, if Claude Opus 4.8 is not using your web search tools, describe clearly why it should and how.